**Q: A lot of our friction comes from passing work from one person or desk to the next. Is it right that agents make those handoffs simpler?**

That is the claim in Anthropic's guide "The AI investment firm." Because an agent can take a task through several steps, the guide says, handoffs between people become simpler. This covers handoffs within a team as well as handoffs between teams. The point appears under the practice called "redesign roles for human-agent work," one of six best practices that the guide attributes to the investment firms getting the most from AI.